Where the beta value goes depends on the route to Claude. On the Claude API, `compact-2026-09-04` is sent as a beta header. For Amazon Bedrock's `bedrock-runtime`, it belongs in the request body instead. A developer who wants application-triggered conversation summaries on `bedrock-runtime` therefore puts the value there and calls the InvokeModel API, which is how on-demand compaction is offered, in beta, on that platform.